**Why do examples wrap the path in `Pathname(...)` when uploading to Claude from Ruby? Couldn't I just read the file first?**

You could, since raw contents are accepted too. A `Pathname` buys you two things in the Anthropic Ruby SDK: the file name is sent with the upload, and a large file doesn't have to be paged into memory. Either reason, or both, is enough to choose it.

```ruby
require "pathname"

anthropic = Anthropic::Client.new
file_metadata = anthropic.files.upload(file: Pathname("/path/to/file"))
puts(file_metadata.id)
```

`Pathname` is a Ruby class that you load with `require "pathname"`. The call returns metadata about the upload, and its `id` field is what the last line prints.